**`backend: azure` setup**

`backend: azure` points the file store of self-hosted Claude Managed Agents on Kubernetes at Azure Blob Storage, which turns on the preview Files API. It takes an account and a container, placed under `server.config.files.store` in the server values file:

```yaml
server:
  config:
    files:
      store:
        backend: azure
        azure: {account: acmecmafiles, container: files}
```

The server's workload identity also has to hold the Storage Blob Data Contributor role.